A florist takes some payments through a service she cannot find among the supported ones, and she wants those payments included in her tax materials. The tax-prep skill in Anthropic's small-business plugin names connectors such as QuickBooks, Xero, Gusto, PayPal and Stripe, but describes them as "the tested paths, not a wall." When an owner wants the flow to use a tool that isn't connected or listed, Claude offers `build-connector`. It checks the connector directory first and otherwise connects through Zapier; it never hand-builds against a raw API. Once the connection exists, the florist's tool joins the tax-prep skill like any other optional connector. It operates under the same approval gates as the rest.